**VideoDB: video understanding for Claude**

VideoDB is a connector listed in the Claude marketplace at claude.com/marketplace/plugins/videodb-connector. With it, Claude can understand what is said and shown in a video, locate the moments that match a request, and turn them into clips that can be played and shared. Work begins from one of two starting points: a public video link or a video already held in the user's VideoDB library.

According to the listing, the answers and summaries that Claude produces through the connector come backed by playable clips of the relevant moments, so a user can watch the passage on which an answer rests. The analysis covers the picture as well as the speech. Scenes, actions and on-screen text are examined shot by shot, and this includes videos in which nobody speaks.

Search also works on speech and picture alike. The connector looks through individual videos and searchable libraries by what is said or by what is shown. It then cuts out the matching segments and can join them into a highlight reel, a montage or a compilation.

For organizing footage, the connector creates shot lists. A shot list describes footage in fields, and the listing names location, shot size, subjects and activities as examples of such fields. The connector also finds relevant footage across the user's library, so the organizing work extends beyond a single video.